**Code review: a Python reporting script after the unified Claude rollout**

A Claude Enterprise organization has turned on the new unified Claude experience (Chat and Cowork unified in admin settings), which merges chat and Cowork. Its Python script totals spend from (product value, amount) pairs that it has already extracted from the Cost and Usage API.

```python
CHAT_AND_COWORK = {"chat", "cowork"}

def chat_and_cowork_total(pairs):
    return sum(amount for product, amount in pairs
               if product in CHAT_AND_COWORK)
```

**Comment 1: the product list is incomplete.** Tokens and spend for the unified experience come back under `chat_cowork_unified`. The `chat` and `cowork` values remain valid and hold usage from members who did not have the unified experience at the time. As written, the total will appear to decline as members move over. Change the set:

```python
CHAT_AND_COWORK = {"chat", "cowork", "chat_cowork_unified"}
```

To request the unified usage alone, filter on that value with `products[]`.

**Comment 2: no new credentials are needed.** Existing access keys for the Cost and Usage API and the Analytics API work. What needs attention is any check against a fixed list of products or fields.

**Comment 3: allow the new Analytics API fields.** Member, skill, and connector rows carry a new object in two parts:

```python
unified = row["chat_cowork_unified_metrics"]
chat_activity = unified["chat"]          # chat activity
session_activity = unified["sessions"]   # cloud sessions and Cowork desktop app
```

Daily summaries also gain daily, weekly, and monthly active user counts, for example `chat_cowork_unified_daily_active_user_count`.

**Comment 4: do not reuse the sum for people.** Adding products is right for spend, tokens, and messages. One person can be active in more than one product, so take the number of people from the overall active users count.